A developer at a tutoring company connects Claude to Zoom, and two calls go wrong in one afternoon. One is rejected outright with a numeric code. The other goes through but returns a complaint inside its result, and she wonders whether these are the same problem.

They may not be. The error-codes reference in the `zoom-mcp` skill of the partner-built Zoom plugin (anthropics/knowledge-work-plugins) says errors can surface from two places. One is the MCP (Model Context Protocol) layer, which produces codes such as `-32001`, `-32602` and `-32603`. The other is the underlying Zoom API-style behavior behind a tool call, such as a `400` validation error carried in the result payload.

She sorts each failure by layer. For the numeric code she checks the token, the tool name or required arguments. For the payload error she corrects the argument value.